**Giving a Claude-built tool its own window**

A bakery owner asked Claude to build a small ingredient-scaling calculator and uses it every morning. Each time she opens Claude Desktop and hunts for it again. She wants it to have its own icon, like any other program on her Mac.

Her calculator is an artifact, and Claude Desktop v18.19841.1 (2026-12-01) added installing an artifact as an app with its own window and icon. The feature arrived in beta on macOS and Windows, so her Mac qualified.

Other setups have conditions. On Enterprise plans, an owner must turn the feature on first. IT admins can turn it off on a computer with settings in the policy templates. It isn't available in third-party deployments, where an organization deploys Claude Desktop with a third-party provider.